A graduate student has used Claude Desktop's SSH sessions with his lab's compute server all semester. Today Desktop refuses the connection with `Host key changed or not trusted`, and he wants to get past the message quickly so he can rerun an experiment.

He first needs to know why the server's host key, the key it presents when an SSH connection opens, is different. A machine that was rebuilt or reinstalled presents a new key. Something that intercepts the connection between his computer and the server also presents a new key.

The deciding question is whether anything changed on the machine. If he has connected before and nothing changed there, he shouldn't connect. If the lab did reinstall the server, he still checks the key before connecting again and trusts it only when its fingerprint matches the machine's own.